An older language-flashcard service still pins `claude-opus-4-5-20251101` for one job and `claude-haiku-5-5` for another. Its new maintainer wants to test how many tokens Claude should spend per reply and needs to know whether both models qualify.

Both do. Effort is the Claude Platform setting for that token spend, set with `output_config={"effort": ...}`, and comparing effort levels is supported on these models:

- Fable and Mythos: `claude-fable-5-2`, `claude-mythos-5-2`, `claude-fable-5-1`, `claude-mythos-5-1`, `claude-fable-5`, `claude-mythos-5`, `claude-mythos-preview`
- Opus: `claude-opus-5-6`, `claude-opus-5-5`, `claude-opus-5`, `claude-opus-4-8`, `claude-opus-4-7`, `claude-opus-4-6`, `claude-opus-4-5-20251101`
- Sonnet: `claude-sonnet-5-6`, `claude-sonnet-5-5`, `claude-sonnet-5`, `claude-sonnet-4-6`
- Haiku: `claude-haiku-5-5`

Appearing on this list does not mean a model offers all five levels (`low`, `medium`, `high`, `xhigh`, `max`). Levels differ by model, so the maintainer removes any level a model lacks, then runs a separate comparison for each model because calibration differs too.